# Review comments on an MCP SEP pull request

This illustrative review covers a Specification Enhancement Proposal (SEP), a design document proposing a Model Context Protocol (MCP) change. The Transports Working Group has agreed to sponsor it. The author pushed a commit with these values:

| Item | Value in the commit |
| - | - |
| `Status` header | `in-review`, edited by the author |
| PR label | still `draft` |
| `Sponsor` header | `Transports Working Group` |
| Prototype | pseudocode inside the document |

**On `Status`.** Please revert this edit and ask your sponsor for the change. Authors do not change `Status` or labels on their own initiative. If the sponsor lacks write access to your branch, they will set the field through you. When reading a SEP's state, remember that the field in the SEP file is the canonical one and the PR label serves only for filtering.

**On `Sponsor`.** The header has to name a person, the Maintainer or Core Maintainer acting for the group, in the form `Name (@handle), on behalf of the Transports Working Group`. A qualified WG Lead (working group lead) may take this role.

**On the prototype.** Acceptance needs working code, so pseudocode by itself is not enough, and neither is a design document with no code. Any of these would qualify:

- a branch or fork of an official SDK that implements the change
- a standalone proof of concept of the key mechanics
- integration tests that exercise the proposed behavior
- a reference server or client

It does not need production quality. It should demonstrate that the core functionality behaves as the SEP describes and that the API design is practical and ergonomic, and it should bring edge cases and implementation problems to light. Include setup instructions so that reviewers can run it.